`stop_reason` is the field that explains why a Claude Managed Agents session went idle, and it lives on the session's `session.status_idle` event. It is absent from the `session.status_idled` webhook, whose payload is thin (event type and resource IDs only), and the session object has no `stop_reason` field either. After the webhook arrives, list the session's events, find the latest `session.status_idle` event, and read `stop_reason` there. The two names differ by one letter: `session.status_idled` is the webhook type, and `session.status_idle` is the session event.